A typical Claude Managed Agents (beta) integration works with agents, environments, and the sessions that combine them. Requests for all three resource types fall under one data handling status: no HIPAA eligibility, and no zero data retention (ZDR) eligibility unless the deployment is self-hosted Managed Agents under Legacy ZDR. In terms of API paths, the endpoints covered are `/v1/environments`, `/v1/agents`, and `/v1/sessions`.